An ended turn does not always mean that the conversation is over. In Anthropic's async tool loop tutorial for the Claude Messages API, `claude-opus-5-6` may call the slow tool `run_tests`, possibly mention that the tests are underway, and end its turn while the work continues in the background. A loop that exited at that point would never deliver the test result, so it has to keep going and send the result once it is ready. The model's other option is an explicit tool call, and the loop must answer that as well. That tool is named `wait`.